**Q: If an AI system is making decisions about people, a privacy impact assessment covers it and we can skip a separate AI assessment. Correct?**

Not according to the use-case-triage skill in the privacy-legal plugin of Anthropic's claude-for-legal repository. When an activity involves an AI system making or influencing decisions about individuals, the skill has Claude say that an AI impact assessment is likely required in addition to a privacy impact assessment (PIA). Its wording on the two assessments is that "they're not substitutes." Claude points the user to a command in the AI governance plugin so that the AI impact assessment runs in parallel with the PIA:

```
/ai-governance-legal:aia-generation [activity]
```

This handoff is one of two cross-plugin handoffs in Step 6 of the triage, and Claude is to raise it only when it is relevant.